A vice president reviewing a draft finds a slide that calls a software company's product "best-in-class" and says it has "many" customers in "several" countries. Nothing on the slide backs the first claim or counts the other two.

Two entries in the IB Terminology Reference address this. The reference is a guide to investment banking (IB) language within the ib-check-deck skill of the pitch-agent plugin in Anthropic's anthropics/financial-services repository. Among its patterns to avoid are superlatives without evidence, and it notes that "best-in-class" requires supporting data. It also lists vague quantifiers, naming "some", "many" and "several", and says to replace them with specific numbers. The vice president sends the slide back asking for data that supports the superlative, plus the actual counts of customers and countries.